**Design note: a change log for preserved-thinking fixes**

Our agent harness calls the Claude API with Claude Fable 5.1, a model with preserved thinking: editing history that was already sent invalidates the `thinking` blocks after the edit. This note defines what we record for each fix.

**One row per diff.** A diff covers a single cause or a single attribution line, meaning one line that `prefix_diff.py` prints for a conversation's first-break pair (the two requests where the history first diverges). Bundled changes can't be reverted cleanly, and their effects can't be told apart.

**Columns, filled in this order:**

1. *Pair diff.* Did the targeted line, such as `messages[0] (user) content[0] (text) changed`, disappear? That is the test of whether the fix is right.
2. *Probe.* This stays blank until the first-break pair is clean. Then the replay probe runs on the same slice of conversations, and we note the share of conversations with a break and the first-break turn, each compared with the previous kept state.
3. *Quality eval.* This is filled in only when an eval exists and the change is of a kind that affects behavior.

**Outcome column:**

| Observation | Entry |
|---|---|
| Attribution line goes to MATCH | Keep |
| Pair diff unchanged, slice never exercised the path | Miss: extend the slice, not the claim |
| Pair diff unchanged, path was exercised | Wrong diagnosis |
| Line cleared, eval moved | Record and revert |
| Line cleared, eval moved, change made for safety | Record; the revert rule doesn't apply |

An unchanged pair diff has two possible explanations, so the author has to establish which one holds before closing the row. A reverted diff keeps its row, because the eval movement is part of the record.